Priya runs a two-person web agency and has started letting Claude write much of the code for client sites. She reads the changes, but she is a designer by training and doubts that she would spot a security hole in code she did not write herself. She wants something that checks Claude's output specifically for that kind of mistake.

The Claude plugin marketplace lists a plugin for this job, called Security Guidance, at claude.com/marketplace/plugins/security-guidance. Its stated purpose is security review for Claude-generated code. The listing describes warnings when Claude edits files, a review of the changed code, and a reviewer for commits. For Priya, the first of these would appear while the work is under way: when Claude tries to write code with a potentially unsafe pattern, Security Guidance shows a warning with specific advice on fixing it.